A marketing analyst at an outdoor clothing retailer spends her mornings working in Claude. Each time her manager asks for campaign numbers, she leaves the conversation, opens her company's Adobe analytics, and copies figures back by hand. She wants to reach that data from where she is already working.

The Claude marketplace has a listing for this: Adobe Customer Journey Analytics, at claude.com/marketplace/plugins/adobe-cja. The listing says it lets users access their Adobe Customer Journey Analytics data directly in Claude. Its headline reads "Run reports using your metrics, dimensions, and segments," so the reports are built on her company's own components.

To start, she opens the listing page and selects "Add to Claude," a link that opens in a new tab. The listed tools include `run_Report`.